**Very long overnight jobs start failing**

A publisher generates long equipment manuals overnight using batch requests on the Claude API. To get each manual in one response from Claude Sonnet 5.5, the developer sends the `output-300k-2026-03-24` beta header and sets a large `max_tokens`. After switching the job to Claude Sonnet 5.6, those requests return errors.

On Claude Sonnet 5.5, that beta header raises the output limit for batch requests. On Claude Sonnet 5.6 the header has no effect, and extended batch output isn't available. A request whose `max_tokens` exceeds the standard limit therefore returns an error, even with the header attached. The parameter is `maxTokens` in the Java and PHP SDKs and `MaxTokens` in C# and Go.

The developer lowers `max_tokens` to within the standard limit for Claude Sonnet 5.6. To fit, she restructures the job so that each request produces one chapter.